`xcode-select` decides which Xcode the iOS Simulator pane in Claude Code Desktop uses when more than one is installed, such as Xcode 26.x alongside Xcode 27. The pane, in public beta on macOS, follows whichever install `xcode-select` points at. To change it, select the install by its path in Terminal:

```bash
sudo xcode-select -s /Applications/Xcode-26.4.app
```

This example assumes the Xcode you want is at `/Applications/Xcode-26.4.app`. Afterward, quit and reopen Claude Desktop so the pane picks up the new selection.